Having added an `identity: aws_credentials` entry to the secrets file of Claude Code's self-hosted Agent Proxy, organization admin Yelena now needs a credential that uses it, so requests get signed as the proxy's AWS identity.

First she restarts the proxy, which is needed after adding or changing the entry because the secrets file is read only at start. Then, on claude.ai, she adds a new custom connector to a Claude Tag bundle. The conditions are the same as for secret references: she needs permission to manage the whole organization, and one of its self-hosted environments must have an Agent Proxy key that isn't revoked or expired. She fills in:

* **Credential type**: **AWS attached IAM role**, found in the list's **Self-hosted agent proxy** group
* **Allowed websites**: the entry's hosts

Finally she clicks **Connect**.